The `failed` rating in the Compliance API's Security posture results response covers more than plain failing checks. It also includes a control that someone attested as Failed (`control_failed`), and an automatic control whose check fails while a Completed attestation is in effect. The Security posture page displays that second case as Passed. As a result, a `failed` count computed from `GET /v1/compliance/organizations/{organization_id}/security_posture` can be higher than the page's, and the `passed` count can be lower.